A batch of castings fails inspection, and the quality engineer has a feeling she has seen this defect before. The evidence is scattered through old reports and supplier email threads. Claude for Manufacturing, a plugin from Anthropic, covers the investigation of a failed inspection. She can have Claude document the failure, check past reports for the same problem, rank the likely causes and draft the corrective action report. Gathering the material is handled by the plugin's Microsoft 365 connector, which links Claude to that software. Claude finds procedures, supplier emails and exported reports in shared folders and inboxes, so she can bring them into one job. Because the plugin's skills are built to end with a user's review, the engineer is the one who verifies the fix for the corrective action report.